# Decision guide: which setting controls models in Claude Desktop's Code tab?

Several controls affect models in local Code tab sessions. Choose by goal.

**You want to restrict what users can select.** Set `availableModels`. The `modelPicker` key won't do this in a local session, where the picker lists the models available to each user's account.

**You want a starting model that users can change.** Set `model` in managed settings. The picker marks it **Set by admin**, and while that label shows, new local sessions favor it over the user's last pick if the user can select it. Another model can still be chosen for any session.

**Your organization default model overrides user selection.** New local sessions then start on that default when it is selectable, even though `model` takes precedence in the terminal. The switch is **Always start with the default model and effort level**, found in **Organization settings > Models** and in each custom role with its own default.

**You run local scheduled tasks with that override on.** A task left on **Default** starts on the `model` value for scheduled runs and **Run now**. If that model isn't available to the user, or the app predates Claude Desktop v5.9827.0, the task starts on the organization default, provided the user can select it.

**You want users to decide.** Remove `model` from every managed source that sets it and have users restart the app. Each user then picks a model before a session's first message, in each folder they use; until then the removed model can still be the starting one. If the override is on, turn it off for the organization and in those custom roles.